The Zoom Number Management API has the base URL `https://api.zoom.us/v2`, according to the endpoint inventory in the Zoom plugin for Claude (repository `anthropics/knowledge-work-plugins`). Every path in that inventory starts with `/number_management/`, so a full request address joins the base URL and the path. Listing phone numbers, for example, looks like this:

```
GET https://api.zoom.us/v2/number_management/numbers
```